**Give me one question to settle cloud vs. self-hosted for my Claude agent. I don't want a comparison matrix.**

Ask whether the agent's tools must run on infrastructure you control. In Claude Managed Agents (beta), a yes points to a self-hosted sandbox, where a worker program on your machines carries out the agent's bash and file tool calls. A no points to the cloud environment, which is the default: Anthropic runs an isolated container for each session, common languages and tools come installed, and you host nothing.

"I'm not sure" counts as a no, and so does being new to the product. A hobbyist building an agent that tidies CSV files, for instance, has no such requirement and should begin in a cloud environment.